A recipe app converts 5,000 scanned-cookbook transcriptions into clean text with Claude, submitted from Go as one asynchronous job. The developer wants a beta feature active and has started looking for a switch inside the loop that builds each request.

The job is a Message Batch, sent through the Message Batches API. In the Claude Go SDK, beta features for a batch are turned on through the `Betas` field, a slice of type `[]anthropic.AnthropicBeta`. The batch-level struct `BetaMessageBatchNewParams` carries that field, so it is set on the struct that describes the whole batch.

```go
params := anthropic.BetaMessageBatchNewParams{
    Betas:    []anthropic.AnthropicBeta{"output-300k-2026-03-24"},
    Requests: requests, // BetaMessageBatchNewParamsRequest values
}
```

The batch is then created through `client.Beta.Messages.Batches`. The beta shown raises the `max_tokens` cap to 300,000 for batches on supported models, which exclude Claude Opus 5.6 and Claude Sonnet 5.6.